**The ledger in the report-builder skill**

The report-builder skill in Anthropic's small-business plugin calls the accounting ledger "the spine of most reports," since most small-business reports resolve to it. Five ledgers are recognized: MYOB, NetSuite, QuickBooks, Xero and Zoho Books. The skill treats them as peers, and whichever one the business has connected supplies the report's ledger figures. Amounts are shown with the business's currency code.